The agent flow of the Zoom Cobrowse SDK has seven steps in the zoom-cobrowse-sdk skill of the partner-built Zoom plugin (anthropics/knowledge-work-plugins). The agent side requests a JWT with role_type=2 from the developer's server and loads an iframe pointing to the Zoom agent portal with that token. The agent enters the customer's 6-digit PIN, and the `session_joined` event fires. From there the agent views the customer's browser, uses annotations, remote assist and zoom, and leaves by clicking the "Leave Cobrowse" button.